**`mcp_server_managed_auth_token_exchanged`**

`mcp_server_managed_auth_token_exchanged` is a Claude Compliance API activity type on `GET /v1/compliance/activities`. It reports the outcome of a user's attempt to get an access token for an MCP server through enterprise managed authorization (auto-connect). Two limits apply. Repeated failures with the same cause may be reported once until the cause changes. Requests refused before any token exchange is attempted are not reported, with two exceptions described under `error_type`: `connector_scope_not_granted` and `identity_assertion_refused`.